While refactoring a booking system, a freelance developer called Inés notices that a message in her coding assistant reads differently than before. It used to tell her that some checks on actions were going through a paid route. Now it warns that this route is going away, and she wants to know what to expect.

The message is a notice from auto mode, one of Claude Code's permission modes. It concerns auto mode falling back to billed classifier requests when checking actions. Claude Code 2.1.327 changed the notice to say that an upcoming release removes the fallback. According to the notice, each action that the fallback would have checked will then be asked about or denied.

The change in 2.1.327 is to the wording of the notice. The removal itself is announced for an upcoming release, so Inés can expect prompts or denials for those actions once it ships.